Someone at a board-game publisher clicked **Generate environment key** in the Claude Console, copied the key to the server that runs a rulebook-formatting agent's commands, and can't get the process there to authenticate. The publisher reaches Claude through Claude Platform on AWS.

That process is the environment worker of a Claude Managed Agents (beta) self-hosted sandbox. With the Claude API, an environment key authenticates the worker to its queue. The key doesn't work on Claude Platform on AWS, and it doesn't work on Claude Models on Google Cloud (Anthropic managed) either, so generating a fresh one won't help. On both platforms the worker signs in with the cloud's own credentials.

For the publisher, that means AWS IAM (SigV4) or an API key generated in the AWS Console. A team on the Google Cloud platform would use Google Cloud credentials.